The stage manager of a community theatre asks the production's assistant to put a tech rehearsal on the calendar and a dress rehearsal after it. The tech rehearsal appears, and the dress rehearsal never does. The program sends one request to the Claude API, runs one tool call, sends one follow-up request and exits.

That one-shot design assumes a single tool call. Real tasks often take more: `claude-opus-5-6` might create the first event, read its confirmation, and only then ask for the second. The fix is an agentic loop, which keeps running the requested tools and feeding the results back until no more are requested. With Anthropic's Python SDK the outline is:

```python
while response.stop_reason == "tool_use":
    # run the requested tool, append its result to messages
    response = client.messages.create(
        model="claude-opus-5-6",
        max_tokens=1024,
        tools=tools,
        messages=messages,
    )
```

The program keeps going for as long as `stop_reason` is `"tool_use"`.